# Filling in a dependency license inventory after a Claude SDK upgrade

Suppose your team keeps a table of dependencies and their licenses, and several services are moving to Claude API version `2026-10-21`. The rule for each row is simple. The first SDK and `ant` CLI versions that use `2026-10-21`, and the ones that follow, are under the Apache License, Version 2.0. Anything earlier stays under the MIT License.

Here is a sample inventory partway through the upgrade:

| Dependency | Installed version | License to record |
| --- | --- | --- |
| `anthropic` (Python) | 2.0.0 | Apache 2.0 |
| `ant` CLI | a v1 release | MIT |
| `@anthropic-ai/sdk` (TypeScript) | 1.0.0 | Apache 2.0 |
| `@anthropic-ai/vertex-sdk` | 1.0.0 | Apache 2.0 |
| `Anthropic` (C#) | 13.0.0 | Apache 2.0 |
| `Anthropic.Mcp` | below 1.0.0 | MIT |

The CLI row still reads MIT because 2.0.0 is its first version on `2026-10-21`.

Companion packages have their own rows because each switches at its own 1.0.0 release. In TypeScript those are `@anthropic-ai/bedrock-sdk`, `@anthropic-ai/vertex-sdk`, `@anthropic-ai/foundry-sdk`, `@anthropic-ai/aws-sdk`, and `@anthropic-ai/google-cloud-sdk`. In C# they are `Anthropic.Bedrock`, `Anthropic.Vertex`, `Anthropic.Foundry`, `Anthropic.Aws`, `Anthropic.GoogleCloud`, and `Anthropic.Mcp`. That is why `Anthropic.Mcp` above is recorded as MIT until it reaches 1.0.0.

A Java service needs no list of exceptions, since the move from MIT to Apache 2.0 applies to every `com.anthropic` artifact in the release for `2026-10-21`.

The new license asks for no edits to application code. Updating the inventory entries is the whole task.